**`SpawnOptions.signal`**

`SpawnOptions.signal` is the `AbortSignal` that the TypeScript Agent SDK gives a custom `spawnClaudeCodeProcess` function, the function an app supplies to start the Claude Code process itself. Forward it as the `signal` option of Node's `spawn()`, and the process stops after the query is aborted. When the process runs in a VM or container, the app should also tear down that VM or container once the signal fires or the process exits.

```typescript
import { spawn } from "node:child_process";

const spawnProcess = (opts: SpawnOptions): SpawnedProcess =>
  spawn(opts.command, opts.args, {
    cwd: opts.cwd,
    env: opts.env,
    signal: opts.signal,
  });
```